**Q: So "what would you do if" questions are allowed under the job-post-builder tips, as long as the candidate is new to that area? Want to be sure before I use one.**

Yes, that matches the guidance. The question writing tips in the job-post-builder skill, part of Anthropic's small-business plugin, distinguish two types. Behavioral questions, which begin like "Tell me about a time...", surface real evidence rather than hypotheticals. Situational questions, which begin like "What would you do if...", are described as fine for roles where the candidate has no prior experience in that specific domain.

The skill's recommended Competency Question Bank is built on the behavioral type, with 4–6 such questions per competency.